**Runbook check: what brings a workspace back after someone switches off its encryption key?**

**Answer:** Re-enable the key, or restore Anthropic's access to it if access was revoked. This applies to a Claude Platform workspace with a customer-managed key (CMEK), meaning a key held in your AWS KMS, Google Cloud KMS, or Azure Key Vault, available through Enterprise Frontier Safeguards (beta) or Enterprise Data Controls.

Two caveats belong in the runbook. Requests that failed while the key was off aren't retried, so any work you still need has to be sent again from your side. Retention periods also keep running the whole time the key is off; disabling it doesn't stop that clock. Recovery assumes the key still exists, because deleting it can't be undone.